A quiz-night host wants his Zoom app to take over the video layout with a game board, to widen its side panel when scores appear, and to pop up an alert inside Zoom when a round ends.

Three Zoom Apps SDK methods cover those jobs, per the zoom-apps-sdk skill in the partner-built Zoom plugin for Claude. `runRenderingContext()` starts the Layers API, which renders in immersive mode (custom video layouts) or camera mode (virtual camera overlays). `expandApp({ action })` expands or collapses the app panel. `showNotification()` shows a notification in Zoom.

For the game board he needs immersive mode, which replaces gallery view:

```javascript
await zoomSdk.runRenderingContext({ view: 'immersive' });

// Exit immersive mode
await zoomSdk.closeRenderingContext();
```

Every method he calls must appear in `config({ capabilities: [...] })`, and `runRenderingContext` requires the `zoomapp:inmeeting` OAuth scope in Zoom Marketplace.